A warehouse-software company sends all of its Claude API traffic from servers with fixed public addresses that it controls. After a key turned up in a shared log, the lead developer asked how to make a stolen key less useful to an outsider.

IP allowlisting, which is in beta, fits organizations in that position. Once it is on, covered endpoints reject requests from addresses that are not listed, and those endpoints include the ones for agents, sessions and vaults. On the covered Claude Managed Agents (beta) endpoints, the check applies both to requests with an API key and to requests with an access token from Workload Identity Federation. A leaked key or token becomes much harder to use on those endpoints.

Two conditions apply. For Managed Agents, IP allowlisting works only on the first-party Claude API, and the list applies to the entire organization.